An instructional coach opens the data file behind a differentiated science lesson and looks for the event that students spend the lesson trying to explain. No field has "phenomenon" in its name, so she wonders where it went. In the `k12-lesson-differentiation` skill from Anthropic's repository anthropics/k12-teacher-skills, the science mapping for `differentiation.json` stores the lesson's anchoring phenomenon in `shared.anchor_task`. The field sits under `shared`, and students in every tier (below, at and above proficiency level) work from the same phenomenon. The coach should not confuse `anchor_task` with `anchor_activity`, which is the "If you finish early" task printed identically on all three worksheets. For science lessons, `shared.anchor_task` is the anchoring phenomenon.